A nightly job at a weather startup has lost access to one workspace on Claude Platform. The job runs under a service account, and the site reliability engineer cannot tell whether the account was retired or only taken out of that workspace.

The Claude Compliance API's activity feed separates the two cases. The lifecycle of a service account is recorded as `platform_service_account_created`, `platform_service_account_updated` and `platform_service_account_archived`. Its workspace membership has three types of its own: `platform_service_account_workspace_member_added`, `platform_service_account_workspace_member_removed` and `platform_service_account_workspace_member_updated`, the last of which records a change to the membership role.

She passes the three likely causes to the `activity_types[]` filter:

```http
GET /v1/compliance/activities?activity_types[]=platform_service_account_archived&activity_types[]=platform_service_account_workspace_member_removed&activity_types[]=platform_service_account_workspace_member_updated
```

An archive concerns the account itself, while a removal or a role update concerns its place in a workspace.